**Does the Claude apps gateway store developers' emails or names? If so, for how long?**

It does, in the `principal_emails` table, which contains PII. For each principal, meaning a developer who has used the gateway, the table holds the last-seen email, display name, and identity provider (IdP) groups. The gateway has no user directory and records these values from each user's own session JWT. Retention is set by `admin.identity_retention_days`, which defaults to 90, and the count runs from the principal's last activity. An hourly sweep enforces the window. From gateway v2.1.317, a second table with PII, `principal_groups`, uses the same setting.